**The seven-step Claude Tag audit**

An organization-wide audit with the Claude Tag API (beta, Claude Enterprise only) runs in this order, reading every page of each list:

1. Call List Slack Workspaces with inherited values.
2. Call List Slack Channels for each workspace, the same way.
3. List channels stored under a connected Enterprise Grid's ID.
4. Call List Bundles and list each Bundle's targets (its attachments).
5. Match targets to channels and workspaces.
6. Check claude.ai for what the lists leave out.
7. Flag what your policy forbids.